`BetaAdvisorTool20260301` belongs with the beta types of the Anthropic C# SDK and is the key class for the Claude API advisor tool. Code that uses it imports the beta message namespace and sends requests through `client.Beta.Messages.*`, not `client.Messages.*`:

```csharp
using Anthropic;
using Anthropic.Models.Beta.Messages;
```

The accompanying `MessageCreateParams` must be the one from that beta namespace too, since a non-beta class with the same name also exists.